A security consultancy is writing a tool that helps its analysts triage vulnerability reports. The lead developer knows the model ID `claude-mythos-5-1` and wants to know what has to happen before the company can use it.

Knowing the ID isn't enough, because Claude Mythos 5.1 requires verification. Only organizations verified through one of Anthropic's verification programs can use this model. To request access, an organization applies to the program that covers its use case.

One such program is the Cyber Verification Program, described at https://support.claude.com/articles/14604842. The consultancy should check whether that program covers its work and, if so, apply there. An organization with a different use case applies to whichever Anthropic verification program covers that use case. The model behind the access requirement is the same as Claude Fable 5.1.